# A conversation between two engineers about refused Claude requests

**Ines:** Our Go service sometimes gets a refusal from Claude. I was about to write a retry that switches models.

**Tomas:** You may not need to. The Claude SDKs have client-side fallback, in beta. It's middleware, code that runs around each request. You give the client a list of models once, and a refused request is retried on the next one from inside the SDK. The user gets an answer, and your app carries no retry code.

**Ines:** Is that only for Python?

**Tomas:** Go has it, and so do Python, TypeScript, C#, Java, PHP and Ruby.

**Ines:** Then I'll turn it on everywhere.

**Tomas:** First check whether server-side fallback is available to you. When it is, it's the better option, because the work is done in one request. The client-side version needs two.

**Ines:** What about the nightly script? It posts to the API over HTTP with no SDK.

**Tomas:** That one writes its own retry and uses fallback credit, which keeps a cached conversation from being billed as a second cache write. The same advice applies to any service that needs custom retry logic.

**Ines:** We also have a workflow on Managed Agents.

**Tomas:** Client-side fallback doesn't reach it. The feature exists only on the Messages API, so with Managed Agents you handle the refused turn separately.

**Ines:** That gives three cases. The Go service takes server-side fallback if it can and the middleware if it can't, the HTTP script gets a manual retry, and the Managed Agents workflow deals with refused turns by itself.